`block.type` identifies each content block in a Claude API response read through the Anthropic Python SDK. When a request combines thinking and tools, the value can be `thinking`, `tool_use` or `text`. A `thinking` block exposes `block.thinking`, a `tool_use` block exposes `block.name` and `block.input`, and a `text` block exposes `block.text`. On Claude 4.7 and later models, `block.thinking` is empty by default unless `display` is `"summarized"`.

```python
# response is the result of a Messages API call with thinking and tools
for block in response.content:
    match block.type:
        case "thinking":
            print(f"Thinking: {block.thinking}")
        case "tool_use":
            print(f"Tool call: {block.name}({block.input})")
        case "text":
            print(f"Response: {block.text}")
```